**Q: So with the Zoom Video SDK on Windows I have to override every delegate callback, even the recording and screen-share ones I'll never touch?**

Yes. A class derived from `IZoomVideoSDKDelegate`, the interface through which the SDK delivers events, must implement all of its pure virtual methods, and the Zoom plugin's example in Anthropic's knowledge-work-plugins repository puts their number at 80+. An empty body is enough. The example stubs out whatever it doesn't use, including the `onSessionLeave` overload that takes a reason, while its no-argument `onSessionLeave()` does real work.

```cpp
void onSessionLeave(ZoomVideoSDKSessionLeaveReason reason) override {}
void onSessionNeedPassword(IZoomVideoSDKPasswordHandler* handler) override {}
void onUserShareStatusChanged(IZoomVideoSDKShareHelper* helper, IZoomVideoSDKUser* user, IZoomVideoSDKShareAction* action) override {}
void onCommandReceived(IZoomVideoSDKUser* sender, const zchar_t* cmd) override {}
void onCloudRecordingStatus(RecordingStatus status, IZoomVideoSDKRecordingConsentHandler* handler) override {}
```